**Anthropic as a qualified invoice issuing business**

"Qualified invoice issuing business" is the registration that Anthropic has completed in Japan in connection with Japanese consumption tax (JCT), the 10% tax that Anthropic levies on services for Japanese customers effective April 1, 2026. The registration allows corporate customers to claim input tax credits for JCT. Those credits are for corporations; individual customers using Anthropic services personally cannot receive them.